`workloadapi.NewJWTSource(ctx)`, from `github.com/spiffe/go-spiffe/v2/workloadapi`, creates a go-spiffe source of JWT-SVIDs, the signed tokens that carry a SPIFFE workload's identity. A Go program calling the Claude API through Workload Identity Federation closes the source with `defer source.Close()` and wraps it in a token provider for the Anthropic Go SDK. With that provider, spiffe-helper is unnecessary.

```go
ctx := context.Background()
source, err := workloadapi.NewJWTSource(ctx)
if err != nil {
	panic(err)
}
defer source.Close()

fetchJWTSVID := func(ctx context.Context) (string, error) {
	svid, err := source.FetchJWTSVID(ctx, jwtsvid.Params{Audience: "https://api.anthropic.com"})
	if err != nil {
		return "", err
	}
	return svid.Marshal(), nil
}
```